While building a desktop chat client, Tomasz notices that a server's mid-call replies carry a string that looks like encoded data. He considers decoding it to show users a progress hint.

Under the Model Context Protocol (MCP) proposal SEP-2322, "Multi Round-Trip Requests" (created 2026-02-03, Final), he must not. That string is `requestState`, an optional field of `InputRequiredResult`, the result a server returns when it needs more information before finishing. A client must treat `requestState` as an opaque blob and must not interpret it in any way.

His client's whole job is to keep the value and echo it when it retries the original request. If the server sent `"requestState": "foo"`, the retry's `params` contain `"requestState": "foo"`. This echo is what lets the server stay stateless between the two requests. Changes made after the SEP was finalized appear in the current MCP specification.